**If I call `sessions.update()` in Claude Managed Agents, does it leak into my other sessions? And what can it change?**

It stays within the one session. `sessions.update()` changes `tools` or `mcp_servers` on a single running session without touching the agent object, the saved configuration that sessions reference. Other sessions built on that agent are unaffected.

It doesn't cover `vault_ids`, which attaches only when the session is created. Pass `vault_ids` to `sessions.create()` up front if the run needs it.

For a change that new sessions should pick up, update the agent with `POST /v1/agents/{id}`, or edit its file and re-run `ant apply` if the agent is managed that way. Managed Agents is in beta.